**My team has a bunch of Bruno collections, and I assumed that adding the Bruno plugin for Claude would move our requests and environments off my laptop into some hosted store. Have I got that right?**

No, that assumption is mistaken. According to the Bruno plugin's listing in the Claude marketplace, "Requests, folders, and environments stay as plain files on your machine." Those three parts of a Bruno API collection remain where they are, on your own computer, and they keep the form of plain files. The plugin lets you discover, inspect, edit, and run the collections from Claude while the requests, the folders, and the environments continue to live locally as files.